Twice this week, Tomás, a freelance web developer, has hit his Claude.ai usage limit in the middle of a client fix. He already has a custom statusline script in Claude Code and wishes it could show how close he is before the limit arrives.

The data he needs came with Claude Code 2.1.80, released March 19, 2026. That version added a `rate_limits` field to statusline scripts so that they could display Claude.ai rate limit usage. The field covered two windows, the 5-hour window and the 7-day window, with two values: `used_percentage` for how much has been used and `resets_at` for when the window resets.

Tomás can update his script to read `rate_limits` and print both windows, after running `claude --version` to confirm he has 2.1.80 or newer.